**Q: Claude Code says my account is on hold. Where do I find out why, and can I contest it?**

Go to https://claude.ai/restricted, where you can view details about the hold or appeal it. Claude Code includes that address in both versions of the message:

```
Your account is on hold and can't use Claude Code. View details or appeal: https://claude.ai/restricted
Your account is on hold and can't sign in to Claude Code. View details or appeal: https://claude.ai/restricted
```

One wording says the account can't use Claude Code, and the other says it can't sign in to Claude Code. Each is classified as an authentication error, and each sends you to the same page for the details and for the appeal.